Suppose a developer has written an Agent Skill for Claude that tests code and now needs a label that tells readers what activity it covers. Capital letters, spaces and underscores are ruled out, since the `name` field in `SKILL.md` is limited to lowercase letters, numbers and hyphens. Turning the verb into its -ing form and joining the object with a hyphen produces `testing-code`. This verb + -ing construction is called gerund form, the pattern that Anthropic suggests for Skill names, and it also yields `writing-documentation`, `processing-pdfs`, `analyzing-spreadsheets` and `managing-databases`.